A biostatistician opens a forecast of a trial's chance of success and wants to know where the number could be wrong. She has read reports that spent pages on how the simulation was built and a paragraph on the assumption that decided the result.

The Clinical Trial Forecast skill in Anthropic's anthropics/life-sciences repository addresses this in its report style guide, prompts/STYLE_GUIDE.md. The skill estimates the probability that a registered clinical trial meets its goal, and the guide is loaded into every report-writing prompt. Its section "Attention proportional to load" tells Claude that the report's space and prominence follow what is load-bearing for the forecast's uncertainty, not the model's mechanics. The length of a passage is therefore meant to show her how much the forecast's uncertainty rests on it.